**Design note: one agent loop or many subagents**

*Context.* Our team is building a code-maintenance tool on the Claude Agent SDK, the Python and TypeScript library that brings Claude Code's tools and context management into a process we operate. This note records the concepts and reading behind the design.

*The basic unit.* Work in the Agent SDK is driven by the agent loop, the name for how Claude plans, calls tools, and judges that a task is complete. For a small job, such as repairing one failing function, we expect to hand the task to a single agent and let its loop run until Claude decides the work is done.

*Larger jobs.* The Agent SDK also supports subagents, which are specialized agents spawned to handle focused subtasks. If our tool has to cover many modules, we may need to run a number of them. Anthropic's Claude Code team has written about this problem: it relies on dynamic workflows to orchestrate many subagents at the same time. The write-up is a blog post about agent harness design, found at https://claude.com/blog/a-harness-for-every-task-dynamic-workflows-in-claude-code. Everyone working on orchestration should read it before we settle on a structure.

*Language.* The Agent SDK is offered as a Python SDK and as a TypeScript SDK. The Claude Code docs carry a separate, complete API reference with examples for each, so either choice is documented. We will pick the language our service is already written in and work from that language's reference.